**Q: If I tell Claude Cowork to write a role spec "in our standard format," how would it know what our format is?**

It learns that from your working folder. Drag the files you'll use (the role spec template, the leveling guide and the team charter) into one folder on your machine, then point Cowork at it. For example, a folder `Hiring / Senior-PM-Growth` could hold `role-spec-template.docx`, `leveling-guide-2026.pdf` and `growth-team-charter.docx`. Cowork reads from that folder during the hiring-manager intake and writes the finished spec back to it. Keeping the template and leveling guide there also buys consistency: "our standard format" and the level definition mean the same thing for every manager who runs the intake.